Step 1b of the earnings-analysis skill's workflow in anthropics/financial-services is "Understand Company's Fiscal Calendar." After identifying the latest quarter from search, Claude is told to work out the company's fiscal year so the quarter is interpreted correctly. The workflow notes that many companies state their fiscal year in the earnings release header, and suggests searching `[company] fiscal year calendar` if needed. For a calendar-year company, Q1=Jan-Mar, Q2=Apr-Jun, Q3=Jul-Sep and Q4=Oct-Dec.